**I'm new to the Zoom Contact Center API and keep seeing both "dispositions" and "disposition sets" on queues. How do I attach and detach each kind?**

Each kind has its own paths, as listed in the partner-built Zoom plugin's Contact Center reference. For dispositions, use `/contact_center/queues/{queueId}/dispositions`: GET lists them (`getQueueDispositions`) and POST assigns them (`assignQueueDispositions`). For disposition sets, use `/contact_center/queues/{queueId}/dispositions/sets`: GET lists them (`getQueueDispositionSets`) and POST assigns them (`assignQueueDispositionSets`).

Unassigning is a DELETE with the item's ID in the path. The first call below is `deleteQueueDisposition` and the second is `deleteQueueDispositionSet`.

```
DELETE /contact_center/queues/{queueId}/dispositions/{dispositionId}
DELETE /contact_center/queues/{queueId}/dispositions/sets/{dispositionSetId}
```